A product manager trying the desk_agent eval from the latency cookbook in Anthropic's claude-cookbooks repository asks how the assistant should decide between paying for a repair and paying out the car's value.

Step 9.5 of the fictional Acme Insurance manual is the total loss test. A vehicle is a total loss when the adjusted repair cost times 1.10, the supplement reserve, is at or above the threshold percentage of ACV, the vehicle value computed in that step. The threshold is 75%, or the 3.5 figure for the state where the vehicle is garaged (the policy address) if higher. Rental and salvage handling stay out. At 75%, a $7,000 repair becomes $7,700, above $7,500 on a $10,000 ACV. For a total loss, the vehicle amount is ACV plus sales tax on the ACV at the file's rate plus the title fee; otherwise it is the adjusted repair cost.